The ways to build with Claude on AWS include Claude on Amazon Bedrock, Claude Platform on AWS, Claude Enterprise in AWS Marketplace and Claude Desktop on Amazon Bedrock. Anthropic says many companies choose based on who will work with Claude, whether developers building products or employees doing everyday work. Companies also consider whether they want AWS or Anthropic to operate the service. Customers can combine options as their needs change.